**Can a Claude Code hook tell what effort level is active? I'd like to log it next to each tool call.**

It can. The hook's JSON input has an `effort` object, and its `level` is the effort level setting at the time the hook runs: `"low"`, `"medium"`, `"high"`, `"xhigh"` or `"max"`. That includes a level set by a skill, by a subagent or by `ultrathink`. The environment variable `$CLAUDE_EFFORT` holds the same level, so a shell script can read it from there.

The field is present for `PreToolUse`, `PostToolUse`, `Stop`, `SubagentStop` and other events with a tool-use context, and only on models with effort. For logging per tool call, `PreToolUse` or `PostToolUse` fits. If the model doesn't support your chosen level, `level` shows the one that ran.